**My agent fires at the top of each hour, and a second job grabs its output at :05. Safe?**

No, the agent may not have started by then. Claude Managed Agents scheduled deployments (beta, `managed-agents-2026-04-01`) list the exact configured times in `schedule.upcoming_runs_at`, but actual execution is jittered to distribute load. The jitter is up to 15% of the interval between runs, floored at 5 seconds and capped at 9 minutes. An hourly deployment can therefore fire up to 9 minutes late, well past your :05 pickup. Don't build a downstream deadline on the listed timestamp. Have the second job react to the session's progress through its event stream or webhooks instead.